**How many rounds of tuning does an Agent Skill description need? Mine has stopped getting better.**

Five iterations of the optimization loop (evaluate, identify train set failures, revise, repeat) are usually enough.

If performance is not improving, the description may not be the problem at all. Look at your eval queries, the labeled test prompts you are scoring against. They may be too easy, too hard, or poorly labeled, for example marked `should_trigger: true` when the skill does not really apply to the request. Review the query set for those three issues before you spend more rounds rewording the description.